Editing the text of `SKILL.md` takes effect within the current Claude Code session through live change detection, but other files behave differently when the skill's folder doubles as a plugin. An edit in `hooks/`, `output-styles/`, `agents/`, or `.mcp.json` isn't applied automatically, apart from a mod's module file in `hooks/` when it reloads by itself. To apply those edits, run:

```
/reload-plugins
```